**The Bedrock example in the commerce-agents deployment guide**

`docs/deployment.md`, the deployment guide of Anthropic's commerce-agents repository, gives a worked example that points the Agent SDK shopping agent at AWS Bedrock. It calls `make_options()`, adds `CLAUDE_CODE_USE_BEDROCK` set to `"1"` and `AWS_REGION` set to `"us-east-1"` to `options.env`, sets the model to `us.anthropic.claude-sonnet-5-5`, and then opens the client.

```python
from claude_agent_sdk import ClaudeSDKClient
from shopping_agent_sdk import make_options

options, toolset = make_options()
options.env.update({"CLAUDE_CODE_USE_BEDROCK": "1", "AWS_REGION": "us-east-1"})
options.model = "us.anthropic.claude-sonnet-5-5"
async with ClaudeSDKClient(options=options) as client:
    ...
```